A finance analyst looks at a chart of monthly revenue that Claude Tag has just posted from the team's data warehouse, and the total seems higher than the figure she reports. She suspects that refunds were handled differently, but the chart alone can't tell her.

The place to look is the query that Claude Tag posts in the thread together with the chart. Opening it shows what was counted and what was left out. If her team counts the metric another way, she replies in that same thread and says so, for example by asking that refunded orders be excluded. Claude redraws the chart from her correction, so she has no need to rebuild it somewhere else.